"Cross-language phonetic and translation-equivalent analysis not performed — this is the most common source of cross-border conflicts." That sentence opens the disclosure Claude is to give when it cannot analyze a mark across languages for a non-English-speaking jurisdiction. The analysis itself looks at non-Latin-script registrations that sound alike once romanized, at the mark written in Thai, Hangul, Arabic, Cyrillic or Chinese/Japanese/Korean script, and at translations. Sweeping English phonetics alone would overlook these conflicts, according to `/ip-legal:clearance`, the trademark triage skill in Anthropic's claude-for-legal repository.